Meta Ads by OG, a Claude marketplace plugin for Facebook Ads and Instagram ads, handles both creation and management, according to its listing. Users can create campaigns, ad sets and ads from Claude, and they can manage budgets, audiences and creatives. The listing states two defaults for this work: new campaigns start paused, and account changes show a preview first.